Tired of an MCP message type he considers obsolete, a gateway engineer drafts a one-line change that simply labels it as going away. That shortcut skips the required process.

Under SEP-2596 (created 2026-04-17, status Final), deprecating a Model Context Protocol feature is a specification change and needs its own SEP, following the SEP guidelines. That deprecation SEP MUST do four things:

1. Name the feature and link to its `schema.ts` definition, where one applies, and to the specification prose.
2. Give a rationale against the deprecation criteria: superseded, an unmitigable risk, or negligible adoption.
3. Document the migration path, or say explicitly that none is required.
4. Specify the minimum deprecation window, the months the feature must stay Deprecated before removal is possible.

Because SEP-2596 is preserved as the design that was accepted, he should also check the current specification for later changes.